Tomás, a help-desk technician, needs to copy one employee's project files off an old laptop, and searching the disk by file name has turned up nothing useful. The employee works in Claude Desktop on third-party (3P), and the app itself shows where the files are kept.

In Claude Desktop 19.9903.0 or later, Tomás opens **Settings > Desktop app** on the old laptop and reads the path under **Storage folder**. If the app is older than 19.9903.0, the path appears under **Cowork files** in **Settings > Cowork**. By default, the project's folder sits in the **Projects** folder at that path.

This lookup matters when an export from a version before 6.28899.2 left out files of a project that was then merged into another project. A later import doesn't bring those files, so the folder has to be copied manually.